`github.com/anthropics/anthropic-sdk-go/v2/googlecloud` is the import path of the Go SDK's beta package for Claude Models on Google Cloud (Anthropic managed). It becomes available after fetching the `/v2` module:

```bash
go get github.com/anthropics/anthropic-sdk-go/v2
```
```go
import "github.com/anthropics/anthropic-sdk-go/v2/googlecloud"
```

Projects that remain on the bare module path import `github.com/anthropics/anthropic-sdk-go/googlecloud` instead, which needs v1.83.0 or later. All imports of the SDK must use the same path, because a mix of the two doesn't compile.